A café owner dreads two requests from her accountant: clean books when each month ends, and numbers for quarterly taxes. Her card sales never seem to match what the books say.

Two skills in the Claude Small Business plugin split this work. For the monthly close, month-end-prep reconciles the books against her payment processors, flags what's off, and writes the close packet for the accountant. For taxes, tax-season-organizer calculates quarterly estimated taxes or builds a year-end 1099 list, formatted for the accountant. Both read by default from tools such as Intuit QuickBooks, Xero, Square, Stripe and PayPal.

A skill is a set of instructions for one task, and she runs either by typing `/` and choosing it or by describing the job in plain English. The plugin works with a Pro, Max, Ultra, Team or Enterprise plan and is added in Claude on the web or desktop.